**Q: Half my team seems wary of the AI tool we're piloting. We walked them through every feature, and it hasn't helped much. What else can we try?**

A: Anthropic's Enterprise AI Transformation Guide says user resistance and adoption gaps emerge when team members feel threatened by AI or find new workflows disruptive. On training, it recommends hands-on sessions that build confidence rather than just explaining features. It also advises involving people early in pilot design and celebrating early adopters who become internal advocates. When a team member discovers a better way to use the technology, the guide says to amplify that insight across the organization.